Copying IDs from one file to another, and remembering to create the skill before the agent and the agent before the deployment, is work you can skip when declaring Claude API resources as files. `ant apply` (`ant` CLI 1.30.0 or later) works out the dependency order and substitutes each real ID. You only write a relative path to the other resource's file, such as `../agents/reviewer.md`, in the field that takes the ID. Use CLI version 1.40.0 or later if the path goes under `multiagent.workflows.predefined_agents` or `multiagent.subagents.predefined_agents`.